If the customer's bucket is attached today and their key will follow in a later call, keep the linked workspace silent in between: no live requests and no tests. Putting both in the same Claude Admin API request is also allowed. This choice arises for platforms serving a customer who uses a key, in a workspace already tied to that customer's user profile, and it is the final step of turning on Enterprise Frontier Safeguards (EFS).